**Our developers say a Claude Code session costs about the same as chatting with Claude. Is that right?**

No. On Claude Enterprise, core chat is the lower-intensity surface: its token usage scales with message length and conversation history. Claude Code is higher intensity, because each session carries system prompts, file context, tool calls, and multi-turn reasoning. Claude Cowork is also higher intensity. Its agentic workflows, multi-step tasks, and Skills generate significant intermediate tokens that end users may never see.

Your developers' assumption is understandable, since people running these workflows may not realize how token-heavy they are. A single Cowork task or Claude Code debug session can consume many more tokens than chat, so admins should state that in any onboarding they send.